Scientists become advocates for AI instead of skeptics when they see it aimed at the problems that frustrate them daily, according to Anthropic. Finding those problems means asking about time lost to manual assembly work, workflows that feel broken, and the causes of late nights spent by regulatory teams compiling submissions. Beginning there, and not with evangelism for the technology, earns trust and ties the strategy to real needs. Anthropic's Enterprise AI Transformation Guide for Life Sciences presents this advice under the heading "Prioritize deep listening."